**Go/no-go gates before renaming databases on Kubernetes (self-hosted Claude Managed Agents)**

Use these gates during a backup restore, after the backup is loaded into a second database. Pass each one in order. Renaming the databases while components are still running can cost sessions created since the backup their files before you have copied them.

**Gate 1: Is automated sync off?** If Argo CD or a comparable tool manages the deployment, disable its automated sync now. Left on, it can revert your changes and bring stopped components back up. Re-enable it only when everything is running again and the tool's source matches what you deployed.

**Gate 2: Does `$server` have a value?** Components carry an `anthropic.com/role` label set to `server`, `dispatcher` or `sandbox`. Use it to find the server Deployment in the `cma-server` namespace:

```bash
server=$(kubectl -n cma-server get deployment -l anthropic.com/role=server -o jsonpath='{.items[*].metadata.name}')
echo "$server"
```

A blank line is a no-go. Confirm which cluster `kubectl` targets.

**Gate 3: Is every environment stopped?** The dispatcher manages sandboxes. Run this block for each environment, replacing `cma` after `-n` with that environment's namespace. The wait allows 2 minutes.

```bash
kubectl -n cma scale deployment cma-dispatcher --replicas=0
kubectl -n cma wait --for=delete pod -l anthropic.com/role=dispatcher \
  --field-selector=status.phase=Running --timeout=2m
kubectl -n cma delete pod -l anthropic.com/role=sandbox
```

**Gate 4: Are the servers gone?** They stop after the dispatchers and sandbox pods, and the wait allows 90 seconds.

```bash
kubectl -n cma-server scale deployment/$server --replicas=0
kubectl -n cma-server wait --for=delete pod -l anthropic.com/role=server --timeout=90s
```

With all four gates passed, rename the databases.